The hook-development skill, part of the plugin-dev plugin in the anthropics/claude-plugins-official repository, advises quoting every bash variable in Claude Code hook scripts. Hooks are scripts that run in response to Claude Code events, and the skill treats quoting as a security practice for them. It labels the unquoted forms as bad because they carry an injection risk.

```bash
# GOOD: Quoted
echo "$file_path"
cd "$CLAUDE_PROJECT_DIR"

# BAD: Unquoted (injection risk)
echo $file_path
cd $CLAUDE_PROJECT_DIR
```